**Our customers are slow to reply, and honestly half our RFQs show up missing something. Do we get nothing from the Claude for Manufacturing plugin until they answer?**

You get a recommendation right away. The `customer-inquiry-intake` skill scores bid or no-bid immediately on what is known, because most requests for quote (RFQs) arrive with at least one gap, and an inquiry left unscored for a week is the kind that joins the unbid book, the RFQs that never get quoted. While questions remain open, the recommendation is marked provisional and names the specific unanswered questions that would change it. The skill's example: "Provisional bid. If the material is 4140 rather than 4130 this becomes a no-bid — we have never held this tolerance in 4140 on this process." That tells the estimator which answer to chase.